**How Claude API requests are authorized when managing OpenTelemetry destinations**

An OpenTelemetry destination tells the Claude API which OTLP endpoint should receive its spans and how to authenticate with that endpoint. Destinations can be added through the Admin API, which needs admin credentials. The form of those credentials depends on the platform.

**Claude API.** Two routes work. A person signs in to the `ant` CLI as an admin, or software presents an `org:admin` token for a service account that holds the admin role. API keys are a poor fit. A Console Admin API key is always refused for changes to destinations, and other API keys are refused by default.

Signing in to the CLI has a side effect. A sign-in with `--profile` turns that profile into the active profile, and SDK clients and `ant` commands that name no profile start using it, unless `ANTHROPIC_API_KEY` is set. The sign-in prints the name of the profile that was active before, and passing that name to `ant profile activate` restores it.

**Claude Platform on AWS.** Requests are signed with AWS credentials and go to `https://aws-external-anthropic.{region}.api.aws`. Who may manage destinations is set by the IAM policy. Each Admin API request is limited to the workspaces of your AWS account in the Region that receives the request.

**Claude Models on Google Cloud (Anthropic managed).** Google Cloud credentials authorize the work, whether it goes through the SDK, the CLI or plain HTTP. HTTP clients such as cURL use the base URL for organization-level routes, recognizable by its ending, `/claudeOrganization/invoke`. CLI users skip `ant auth login` and clear CLI credentials such as `--profile` and `ANTHROPIC_API_KEY`.